**The agent's own activity can hold up a call**

While the agent is writing a response, listing the scripts of its thread, or ending one of them, a script's next call may not begin. Other calls can have that effect too, whether they are executing or waiting for your answer. Scripts may also stand still when a large amount of output has not been read by the agent. The first two situations are server delays of calls and the last is a server pause of scripts, both part of async tools in Claude Managed Agents (beta).